Facing professors' questions after a research talk calls for practice ahead of time. One method is to get a list of likely questions, counter-arguments and opposing viewpoints drawn from the presentation, write or give a response to each, and then work on making those responses stronger. Claude handles the anticipating and the strengthening, while the answers start with the presenter. This is the "Prepare for Q&A" follow-up in Claude Academy's Claude.ai use case on turning research into presentations.